`inferenceAnthropicGoogleCloudWorkspaceId` is a string key in Claude Desktop on 3P (third-party) for Claude Models on Google Cloud (Anthropic managed). Shown in the app as "Claude workspace ID" and available since version 19.9903.0, it names the workspace that usage is billed to. The ID to enter is listed in the Claude Console under Settings > Workspaces. Because the key is marked "Consent required", a value from a bootstrap server applies by default only after user approval, unless machine-scoped device management set that server's address.